**Q: We call Claude Opus 4.5 through Amazon Bedrock. I have it in my head that we get more time than people who use the Claude API directly. Am I remembering that correctly?**

Yes. According to Anthropic's November 23, 2026 deprecation notice, AWS listed May 23, 2027 as the retirement date for Claude Opus 4.5 on Amazon Bedrock. That is about four months after January 22, 2027, the retirement date on the Claude API. Amazon Bedrock sets its own schedule, and the May date is AWS's listing. Be careful not to confuse Amazon Bedrock with Claude Platform on AWS, which the notice treats separately: Claude Opus 4.5 retires there on January 22, 2027. Requests to the model fail on a platform once it retires there.